A talent coordinator at a hotel chain keeps retyping applicants' details into letters, and afterward he sometimes forgets to mark them as having reached the offer stage. The records already sit in the company's ATS, the applicant tracking system that holds applications.

Anthropic's HR plugin, in the `knowledge-work-plugins` repository, has a `/draft-offer` skill that covers both chores when an ATS connector is connected. The skill names it with the placeholder `~~ATS` and tells Claude to do two things: pull candidate details from the application, and update the offer status in the pipeline. Both steps are conditional on the connection. With no ATS connected, the command works standalone and he supplies the details himself. To check which tools are connected, or to decode a placeholder, the skill directs him to `CONNECTORS.md`.